# Test plan: an internal tool that enables EFS on existing workspaces

The tool under test calls the Claude Platform Admin API to turn on Enterprise Frontier Safeguards (EFS) in existing workspaces of the organization that carries our customers' traffic.

## Eligibility cases

| Input workspace | Expected tool behavior |
| --- | --- |
| Default Workspace | Stop; these steps exclude it |
| On Legacy zero data retention (Legacy ZDR) | Stop; EFS can't be turned on, so advise creating a new workspace |
| Linked to one customer | Stop; defer to the rules for linked workspaces |
| Any other existing workspace | Continue |

## Precondition cases

When the workspace carries traffic, the tool must ask the operator to confirm three things: the customers' user profiles are approved, their IDs are being sent, and all other traffic has moved out. A missing confirmation fails the run, because Anthropic can refuse requests without an approved ID after EFS is on.

## Request cases

- EFS is turned on in exactly one request, which both attaches the bucket and turns off Anthropic Human Review. A version that attaches the bucket first fails the test, since Anthropic can refuse a bucket or customer-managed key while Human Review is on.
- `safeguards_storage` and `transcripts_storage` name the same bucket.
- A Java or PHP build spells them `safeguardsStorage` and `transcriptsStorage`; a C# or Go build spells them `SafeguardsStorage` and `TranscriptsStorage`.

## Side-effect case

The tool must warn about Access Transparency, the Compliance API record of Anthropic personnel's access to our data. Turning on EFS, turning off Human Review, attaching a bucket, or attaching a customer-managed key each turns it on permanently for that workspace, so testers should treat none of these as undoable. A run that only registers a bucket needs no warning, because registration doesn't turn it on.